**Q: I use Claude Code inside VS Code. It runs on my own machine and picks up our HIPAA configuration, so the BAA must apply to it. Am I missing something?**

Both observations are right, but the conclusion isn't. In a Claude Enterprise organization with the HIPAA configuration applied, the Claude Code extensions for VS Code and JetBrains are available and their sessions do get the configuration. They still aren't covered under Anthropic's Business Associate Agreement (BAA).

The configuration brings Claude Code (local mode) under the BAA, and Claude Code (local mode) includes only the terminal and the Code tab of Claude Desktop. The extensions fall outside that definition even though they run on your computer, so keep protected health information (PHI) out of them.